**Deleting an SSH session can remove uncommitted work**

Uncommitted changes on an SSH host, and the files of a disk mounted in the same folders, can be lost when someone deletes an SSH session in Claude Desktop and confirms. This holds for third-party (3P) installs that don't use the Admin Console, since v19.28495.1 of 2026-12-15. The affected folders are those that the host's `WorktreeCreate` hook made. Ahead of the update, administrators needed to review the hook that runs on them at deletion, `WorktreeRemove`.